**Happy Eyeballs in Claude Desktop**

Happy Eyeballs (RFC 8305) is the connection method that Claude Desktop sessions adopted in v19.28495.1, released on 2026-12-15. With it, a session tries IPv6 and IPv4 addresses in turn, and IPv6 usually comes first. The change had a consequence for organizations that use an IP allowlist: they were told to add both their IPv4 ranges and their IPv6 ranges to it.